URL-based credential selection is how Claude Managed Agents (beta) picks a vault credential for a Model Context Protocol (MCP) server. A vault is a collection of credentials registered once and referenced by ID. The platform compares the credential's `mcp_server_url` with the `url` in the agent's `mcp_servers` entry. Before comparing, it normalizes both values in the same way: the scheme and the host are lowercased, and default ports and trailing slashes are stripped.